The National Domestic Workers Alliance (NDWA), which represents nannies, house cleaners, and home care workers, ratified a set of core AI principles at its national assembly. Under them, AI must enhance and not degrade the quality of work, and human-centered care has to stay at the heart of everything. AI must also protect worker privacy, be opt-in, and be worker-governed.